# Timeline: Claude Mythos models, from limited access to AWS GovCloud (US)

Claude Mythos is the model that Anthropic describes as its most advanced for cybersecurity. Results from an earlier limited-access program preceded its arrival in AWS GovCloud (US).

**April to July 2026: findings from the limited-access program.** A subset of the organizations in Anthropic's limited-access program reported uncovering at least 129,000 verified software vulnerabilities in this period. The figure is self-reported, it is a lower bound, and it covers only some of the participants.

**During the program: a twelve-day review at Booz Allen.** Booz Allen took part in the limited-access program. One of its analysts, working with Claude Mythos Preview, reviewed eight production systems across 138 repositories in twelve days. By Booz Allen's account, a review of that scale would otherwise have required a larger team and several months.

**November 30, 2026: first availability in AWS GovCloud (US).** Anthropic announced that verified organizations can use Claude Mythos 5.2 through Amazon Bedrock in AWS GovCloud (US). It was the first time that Claude Mythos was available there.

**November 30, 2026: the claim made for Mythos 5.2.** In the same announcement, Anthropic said that Mythos 5.2 catches more vulnerabilities than its previous models and does better at reproducing and fixing them.

The model versions in this sequence differ. Booz Allen's twelve-day review used Claude Mythos Preview, while the model released in AWS GovCloud (US) is Claude Mythos 5.2.